A manufacturing engineer has good time records for the turning step on a part but nothing for the milling step, and asks how the work hours for the whole job should be estimated.

In the quote-build skill of Anthropic's Claude for Manufacturing plugin, labor for each operation is setup hours plus run hours at the quoted quantity, × the labor rate. The hours come from a ladder in `hours-ladder.md`, chosen one rung per operation and never by a single rule for the whole job. The rungs, in order, are a current-revision routing, cited; else recorded closed-job actuals; else hours derived from the confirmed geometry estimate; else first principles, naming what would firm them up. Turning and milling can therefore sit on different rungs. The rung, the path and the cutting-data basis go on the internal sheet beside the line.